**Q: We've shipped plenty of web integrations, but this is our first Zoom App. To pull recordings, I take it we go through our own backend with OAuth tokens. Is that right?**

Yes. The Zoom Apps architecture guide in the Zoom plugin for Claude describes this as the server-side data access layer. The app's backend calls the Zoom REST API, which gives access to the full Zoom API, including users, meetings and recordings, and the layer requires OAuth tokens.

The backend gets those tokens by exchanging an authorization code plus the `code_verifier`, after web OAuth at first install or after in-client OAuth on later opens. The other two layers list narrower data: SDK APIs provide meeting, user and participant info, and the `X-Zoom-App-Context` header provides user identity and meeting context.